**Briefing: KPMG's view of Enterprise Frontier Safeguards**

**Subject.** Enterprise Frontier Safeguards (EFS) is an Anthropic offering, in public beta as of November 23, 2026. Anthropic says that it detects sophisticated misuse while remaining compatible with zero data retention (ZDR), under which neither Anthropic nor any cloud providers retain enterprises' data. KPMG had an early look. The views below are those of Todd Lohr, KPMG US Vice Chair and Head of Client Technology & Innovation, in an interview Anthropic published on that date.

**First reaction.** Lohr singled out data retention: "how we will be able to keep the data within our organization and still have access to frontier models." This is critically important, in his view, because KPMG acts as trustee of client data in some of the most sensitive, regulated environments. The firm has to stay within how clients want that data used and what it can be used for.

**Expected effect.** One key tenet of the safeguards architecture, he said, will be KPMG's ability to retain data in cloud infrastructure that it controls. Where data is regulated or highly sensitive, he expected built-in safeguards to let the firm confidently accelerate AI deployment across those client engagements.

**Automated misuse review.** Lohr described this EFS feature as continuously evaluating how AI systems are being used and flagging signs of serious misuse for KPMG's team to review. His case for it rests on scale: as AI becomes more powerful and autonomous, manual processes cannot keep up with identifying potential misuse, emerging risks, and unintended outcomes.

**Fit with existing programs.** KPMG sees the review as a natural extension of Trusted AI, its framework for deploying AI safely, and as an enhancement to its risk management processes. Lohr argued that automated monitoring, KPMG human oversight, governance controls, and independent assurance are stronger and more resilient together than any single approach.